**I've had `TASK_MAX_OUTPUT_LENGTH` in my Claude Code settings for ages to control background task output. Should I raise it for longer jobs?**

Changing it does nothing on current versions. Claude Code removed `TASK_MAX_OUTPUT_LENGTH` in v2.1.277, and it's now a no-op. The variable used to set the maximum number of characters of a background task's output that the `TaskOutput` tool kept, and that tool was removed in the same version.

Claude now gets a background task's results by reading the task's output file with the `Read` tool. On v2.1.277 or later, you can delete the variable from your settings without changing anything.